**I've always gotten reliable extraction by setting tool choice to one named tool so Claude has to call it. That's still the standard trick, right?**

Not on Claude Sonnet 5.6. Tool choice is the Messages API setting that governs whether the model calls tools, and this model takes just two values for it: `auto` and `none`. The other two, `any` and `tool`, are known as forced tool use, and a request to `claude-sonnet-5-6` that contains either one can return a 400 error.

Your extraction step relies on `tool`, so it has to be rebuilt around an alternative to forced tool use before you change the model ID. Search the codebase for `any` as well, since the same rule applies to it. Calls that already use `auto` or `none` meet the tool choice requirement as they are.